Who performs the token exchange for a CI job that manages Workload Identity Federation through the Claude Admin API depends on the client. The Anthropic SDK and the `ant` CLI trade the workload's identity token for an access token on their own; unset `ANTHROPIC_API_KEY` and `ANTHROPIC_AUTH_TOKEN` in that case, since both take precedence over federation. With curl, the job does the exchange itself and stores the minted token in an environment variable. That variable, also the one the SDK and CLI read when a token is already exported, is `ANTHROPIC_AUTH_TOKEN`. A Python client then needs only `anthropic.Anthropic()`.